**`platform_oauth_connection_revoked` in the Claude Compliance API**

`platform_oauth_connection_revoked` is the activity type, in the Claude Compliance API feed at `GET /v1/compliance/activities`, for the revocation of an OAuth connection. An OAuth connection is the consent given to an OAuth app, and once it is revoked the app can no longer get new tokens through it. Coverage is incomplete: not every revocation is recorded. A revocation by the app, or by the organization that registered the app, is recorded only in that organization, if it is recorded at all.